**Which artifact terms did an organization owner accept?**

Using artifacts with the HIPAA configuration enabled has its own terms, and an owner's acceptance of them is recorded in the Claude Compliance API activity feed. The entry identifies the terms in two ways: a version label such as "2026-10-02" in `terms_version_label`, and a hex SHA-256 digest of the accepted terms in `terms_content_hash`. Its activity type is `org_hipaa_artifacts_terms_accepted`, which can be passed as a filter:

```
GET /v1/compliance/activities?activity_types[]=org_hipaa_artifacts_terms_accepted
```